A marine biologist who runs a small university lab wants to turn a general-purpose language model into something that can act as a research assistant with real scientific tools. Her group has not settled on one model, and she does not want a setup that works with only a single one.

ToolUniverse fits that requirement. It appears in the Claude marketplace as a plugin, the ToolUniverse connector, and its listing calls it "an ecosystem for democratizing AI scientists with 600+ scientific tools." The listing also defines it as an ecosystem for creating AI scientist systems from any large language model (LLM), so it is not tied to one particular model. To use it with Claude, she opens the ToolUniverse page in the Claude marketplace and selects "Add to Claude."